Through a cloud provider other than AWS or Google, a music-licensing marketplace serves Claude to record labels. Some labels want their own staff, rather than Anthropic's, to review what safety monitoring finds. The developer can't locate setup steps for that cloud and wonders whom to ask.

What the labels describe is Enterprise Frontier Safeguards (EFS). For customer traffic it is in beta and runs on select models only. On Amazon Bedrock and Claude Models on Google Cloud (Google managed), for example, the list is Claude Fable 5.2, Claude Fable 5.1 and Claude Fable 5.

Claude Platform, Amazon Bedrock, Claude Platform on AWS and both versions of Claude Models on Google Cloud have named setup steps. For any other platform where EFS can be offered, the marketplace contacts its cloud provider's account team. Offering EFS also requires Anthropic's approval.